**Q: BioRender connector for Claude: how many tools, and what are the exact names?**

There are six. The BioRender listing in the Claude marketplace names these tools:

- `search-biorender`
- `render-figure`
- `custom-figure-get-preview-job`
- `custom-figure-create-session`
- `custom-figure-get-session`
- `custom-figure-confirm-preview`

Four of the six names begin with the prefix `custom-figure-`, while `search-biorender` and `render-figure` stand apart from that group. As a whole, the BioRender connector lets you search BioRender's library of scientific templates, find your files, and generate custom first-draft figures with AI directly from Claude.